# How to show a sign-in notice on the Claude apps gateway

The optional `login_notice` key in `gateway.yaml` displays a short message to developers as they sign in. A typical notice states who the gateway is for and where to ask for access.

1. Confirm versions. All gateway replicas need Claude Code v2.1.319 or later. For the notice to show in the terminal, the developer's machine needs v2.1.319 or later as well.
2. Write the text, keeping it to 500 characters or fewer.
3. Set the key at the top level of the file:

```yaml
login_notice: This gateway is for Example Corp staff. For access questions, email it-help@example.com.
```

4. Restart the gateway, which reads its config only at startup.
5. Look for the heading `Notice from <gateway hostname>`. The text appears beneath it on the browser verification page and on the terminal's interactive sign-in screen.

Write the notice for an audience wider than your developers. It is shown ahead of authentication, so any person who can reach the gateway sees it.

A contact address is useful on gateways where every upstream has a `groups` list, the key (v2.1.314 or later on every replica) that limits an upstream to certain identity provider groups. On such a gateway, a developer outside all listed groups is refused without any provider being called:

```text
API Error: 400 you aren't in a group that can use this gateway. Ask your administrator to add you to one
```

The notice can tell that developer whom to ask. The administrator then either adds the person to a listed group in the identity provider or adds an upstream that has no `groups` list.